**Q: Our monorepo has a conda `environment.yml` and a Kubernetes `deployments/` folder. Will Anthropic's `ant apply` ignore those if I point it at the root?**

Don't count on it. `ant apply`, the Anthropic CLI command that syncs Claude Managed Agents resources from files (it needs `ant` 2.18.0 or later), walks `.` or any directory argument to any depth and applies everything that looks like a resource. Conda's `environment.yml` and Kubernetes' `deployments/` use the names it looks for, and so do Claude Code plugins. A cloned repo may also contain files that nobody on your team has read.

The safer habit is to list the files you wrote and to pass a directory only when the whole tree is wanted:

```sh
ant apply --dry-run -v agents/summarizer.md environments/cloud.yaml
```